**What the MCP Python SDK supplies and what the developer writes**

A Python application that talks to a Model Context Protocol (MCP) server needs a real connection to that server and benefits from a convenient way to use it. The Claude Academy course "Building with the Claude API" splits these needs across two components. The connection is supplied by the MCP Python SDK and is called the Client Session. The convenience layer is not part of the SDK: the developer writes it as a custom class, the MCP Client.